**Deleting a session resumed from an SSH host**

Deleting the session in Claude Desktop stops the copying that begins when `/resume` picks up a Claude Code session saved on a Linux or macOS SSH host (Amazon Bedrock, Claude Desktop 6.28899.6 or later). The deletion removes the copy from the device and leaves the host's file, including the turns that Claude Desktop added. Automatic deletion through `codeSessionRetentionDays` doesn't do the same by itself: the session and the copy stay in place unless `codeSessionRetentionIncludeSshAndWsl` is also set to `true`.